Four events bring the agent onto a GitHub pull request: opening it, reopening it, marking a draft ready for review, and the next push to an open pull request that the agent hasn't yet started on. These are the start triggers for PR Steward, and they apply in repositories where its setting is **On**. For pull requests from a bot, automatic starts wait until a check has failed. Claude Team and Enterprise organizations get PR Steward, which handles checks, conflicts, and review feedback, as a public beta.